A new hire at a company that turns podcast transcripts into show notes is learning Claude Platform's vocabulary. She has seen the abbreviation ZDR in a team chat and asks a senior developer whether it has anything to do with the ordinary requests that their service sends to Claude.

ZDR stands for zero data retention, and it does apply here. Standard Messages API calls for generating Claude responses, such as a request that sends a transcript and receives a summary, are eligible for ZDR. The eligibility carries an exception: restrictions apply to Covered Models, a named category of models. The accurate answer for her notes therefore has two parts. Standard Messages API calls are ZDR eligible, and the model that a request names has to be checked against the Covered Models restrictions before that statement is applied to it.